Sessions that keep appearing under the name of a former employee on self-hosted Claude Managed Agents come from schedules the person set up earlier, since neither departure nor loss of a role ends them. An administrator stops them for good by starting in the identity provider, where the person's subject is their `sub` claim or whichever claim `subject_claim` names. With that subject, the administrator lists the person's scheduled deployments, confirms the creator on each result, and archives them one by one.